**Matching a recurring need to a Desktop schedule preset**

A code review that should happen each workday morning but never on the weekend fits a Claude Code Desktop local scheduled task set to **Weekdays**, which leaves out Saturday and Sunday. If it should happen seven days a week at a chosen local time, **Daily** is the preset. A dependency audit on one particular day calls for **Weekly**, where you choose the day and the time from two pickers. Work that repeats once every hour uses **Hourly**.